**Re-running `ant apply` in the road trip planner**

`ant apply`, when run again in the road trip planner quickstart (anthropics/claude-quickstarts), publishes file edits onto the same resources it created earlier. It may instead print `refusing to apply`, which means that a resource was changed or archived in the Console. In that situation the quickstart's `CLAUDE.md` instructs Claude to show the user the reason before reaching for `--force`.